**Comparing several Claude 5 models with spans for each**

An evaluation script sends the same prompt to `claude-fable-5-2`, `claude-mythos-5-2`, `claude-opus-5-6`, `claude-sonnet-5-6` and `claude-haiku-5-5`, and its author wants every request visible in a trace. All five are supported by OpenTelemetry tracing in the Anthropic SDK. The script could also add `claude-fable-5-1`, `claude-fable-5`, `claude-mythos-5-1`, `claude-mythos-5`, `claude-mythos-preview`, `claude-opus-5-5`, `claude-opus-5`, `claude-sonnet-5-5` or `claude-sonnet-5`, which are supported as well.